The Zoom plugin's SDK Size Optimization guide cites Zoom Developer Forum figures showing how CPU architecture choices affect an Android APK. With no Zoom SDK, the APK is about 11 MB. With the SDK, it is about 97 MB for `arm64-v8a` plus `armeabi-v7a`, about 71 MB for `arm64-v8a` only, and about 47 MB for `armeabi-v7a` only. The guide puts the expected saving from the Gradle setting below at about 26 MB.

```gradle
abiFilters 'arm64-v8a'
```